Code Review in Claude Code offers three review levels: Quick, Standard, and Deep. Standard is the default. Admins make the choice, and they make it for each repository, so routine codebases can get a quick pass while the most critical ones get a deep review. Anthropic, which announced the levels with general availability on October 15, 2026, says that every level delivers high-quality reviews.